`cursor_position` is a member tool (one individual action) of Claude's computer use toolset, `computer_toolset_20260801`, and its `tool_result` gives the coordinates as text. Other members such as `left_click` and `type` are also answered in text, where a short acknowledgment like `OK` is enough. Images are needed only for `screenshot` and `zoom`. Their results can carry an `image` block with base64 PNG data, as in this content entry:

```json
{
  "type": "image",
  "source": {
    "type": "base64",
    "media_type": "image/png",
    "data": "iVBORw0KGgo..."
  }
}
```